Oliver is building an alert router that sends bucket setup problems to the right team. Matching on free-form message text has proved fragile, and he wants a stable code to branch on.

The Claude API's Google-managed data controls (beta, `anthropic-beta: google-managed-data-controls-2026-09-01`) provide one for customer-owned Cloud Storage buckets used with Claude on Google Cloud's Agent Platform. Each item in a storage region's `failed_checks` array has a `check` value that names the verification check that failed. It is one of eleven values: `label_mismatch`, `location_mismatch`, `encryption`, `versioning`, `bucket_settings`, `lifecycle_rules`, `deletion_policy`, `grant_mismatch`, `kms_key_refused`, `probe_failed` or `project_not_verified`.

Anthropic may add values, so Oliver gives his router a default branch for codes it doesn't recognize. Each alert also forwards the item's `message`, which says what failed and, where the end customer can fix it, what to change.